A student starts the full answer-quality test from a Claude Cookbook notebook shortly before a lecture and wonders whether it will finish in time and how to tell that it is going well.

The notebook is the retrieval augmented generation guide (July 2, 2024). Its end-to-end evaluation runs over 100 questions and prints running accuracy along the way. In the recorded run, with Claude 3 Haiku generating and Claude 3.5 Sonnet judging, it took about 5 to 8 seconds per question and printed this at the halfway mark:

```
Processed 50/100 questions. Current Accuracy: 0.8000
```

The progress bar showed 05:30 elapsed at that point. Absolute values will differ on current models, so 0.8000 is not a target. Running the evaluations in full may hit rate limits depending on usage tier, and the guide suggests skipping the full end-to-end evaluation to conserve token usage.